To research current market trends in one industry or domain with Anthropic's research-agent demo, a user types a slash command followed by the name of that industry. The demo, which coordinates subagents to research topics and write PDF reports, is part of the GitHub repository anthropics/claude-agent-sdk-demos. The command has this form:

```
/market-trends <industry>
```

The prompt behind it is stored in the file `research-agent/.claude/commands/market-trends.md`.